**Q: Should one Agent Skill procedure cover both building a Word file and changing one, or do they need separate paths?**

Use separate paths behind one opening decision, known as the conditional workflow pattern. Claude determines the task type first, then follows the matching branch:

```markdown
1. Determine the modification type:

   **Creating new content?** → Follow "Creation workflow" below
   **Editing existing content?** → Follow "Editing workflow" below

2. Creation workflow:
   - Use docx-js library
   - Build document from scratch
   - Export to .docx format

3. Editing workflow:
   - Unpack existing document
   - Modify XML directly
   - Validate after each change
   - Repack when complete
```

New documents are built with docx-js, while existing ones are edited as XML with a check after every change. If the workflows become large or complicated with many steps, consider moving them into separate files and telling Claude to read the appropriate one for the current task.